`~~knowledge base` is how the Customer Support plugin in `anthropics/knowledge-work-plugins` refers to the knowledge base tool that a user connects. Two servers are included for this category, Guru and Notion. Confluence and Help Scout are given as other options. The placeholder itself names no product, so a plugin file that contains it points to whichever knowledge base tool is connected, whether that is an included server or an alternative.